**Q: Our static analysis gate throws so many false positives that developers hate it. Presumably the sensible move is to drop the check?**

Anthropic advises against dropping it. Its article "Preparing your security program for AI-accelerated offense" recommends adding static analysis and AI-assisted code review to the continuous integration pipeline and blocking merges on high-confidence findings. If false positives make this impractical, the article says you should keep the check but address the tooling. For a definition of what "passing" a test looks like, Anthropic points to the OWASP Application Security Verification Standard, which sets it out at three different levels of rigor.